Anthropic's trust and safety team evaluated and approved RileyBot's use case immediately, according to Adam Webster, the architect of that Claude-powered K-12 learning assistant. Webster said Anthropic also provided clear guidelines for working with students under 13. In his words, quoted in Anthropic's customer case study on RileyBot, this step "opened up a whole new generation of learners."